**Briefing: the Nimble listing in the Claude marketplace**

**What it is.** The Claude marketplace on claude.com includes Nimble, a connector, meaning an integration that supplies Claude with tools from an outside service. Nimble offers web search and extraction in real time for AI agents.

**How it is added.** Nimble can be added from its listing page, where an "Add to Claude" link opens in a new tab.

**What it claims to do.** In the listing's words, Nimble "connects AI agents to the live web with vertically-tuned search, extraction, mapping, and crawling". These four activities define the product's stated scope.

**What it provides.** The connector has 18 tools. Five of them are `nimble_search`, `nimble_extract`, `nimble_extract_async`, `nimble_map` and `nimble_task_results`. The first four of these names echo three of the four stated activities: search, extraction and mapping. The other 13 tools are divided between crawling, which has four, and agents, which have nine.

**What it says about compliance and scale.** The listing ends its description by calling Nimble SOC 2 compliant and built for production scale. SOC 2 is an auditing standard for service providers' handling of data. Both statements are claims made in the listing, which states them in a single sentence and adds no further detail.